How does a catering company's administrator cut off a link to its menu-costing server that an outsider may be abusing?

The link is a Claude Enterprise MCP tunnel, and an Owner shuts it by archiving. Unless it's already archived, the Owner goes to **Organization settings > Tunnels** (https://claude.ai/admin-settings/tunnels), opens the tunnel's three-dot menu and selects **Archive**. That closes the tunnel's connections, and it is permanent. The Owner then tells the engineer who runs the tunnel stack.

The order changes when an Owner's account is the only thing that could be compromised. In that case each tunnel gets checked first, and only a tunnel with an unknown certificate or token is archived. Should the check find none on any tunnel, the Owner stops there and lets the engineer know.